# Questions and Answers: How Team Knowledge Spreads Through Claude Cowork

These answers draw on Anthropic's guide "Deploying Claude across your organization."

**How does one team's work reach the whole organization?**
The guide's pattern is "bottom-up discovery, top-down scale." Teams first experiment to find what works for their function. The results are then provisioned org-wide through admin-managed plugin marketplaces, which brings version control and the ability to push improvements to everyone at once.

**What happens to knowledge when an employee leaves?**
The guide says tribal knowledge gets encoded and reused "rather than walking out the door when someone leaves." It treats every skill built during a pilot as an asset, so the best rep's call prep becomes everyone's call prep.

**What does a department end up with?**
At Level 4 of the guide's adoption levels, a department has a curated, maintained bundle of skills, subagents and connectors that defines how it works with Claude.

**Does this affect onboarding?**
It does, according to the guide. Installing the department's plugin on day one lets a new hire start at Level 2 instead of Level 0, which is chat. The encoded workflows arrive before bad habits have had time to develop, and the floor for the whole team rises.

**Is there a customer example of encoded knowledge?**
Zapier's product marketing team keeps its voice, positioning intent and page-structure conventions in a custom skill. To prototype homepage messaging before involving design or engineering, the team loads that skill in Claude Cowork, supplies the existing homepage as a baseline and asks for a revised concept. In that workflow, Claude navigates to the live page, identifies the core modules and generates an HTML mockup, while the operator gives directional edits in a review loop.